**`model_binding_mismatch` appears on every turn where we downgrade from Claude Fable 5.1. Did we corrupt the history?**

No. That entry comes from the Claude API's model check, which asks whether the model now answering can read `thinking` blocks from the model that produced them. When your route picks an older model that cannot, the blocks are dropped and those turns carry `model_binding_mismatch`. It means reasoning was lost by routing, which is a different finding from a prefix break caused by edited history.

Changing `messages` will not clear it; the remedy is deciding where the conversation gets routed. Report the affected conversations and turns beside the prefix breaks. Still scan every turn, because the model check runs first and a downgrade can hide a real edit until the next Claude Fable 5.1 turn.